**Onboarding memo: the Java class that submits our beta batches to Claude**

Welcome aboard. You are taking over the class that sends long translation jobs to Claude's Message Batches API, the asynchronous way to run many Messages API requests. These jobs rely on `output-300k-2026-03-24`, a beta feature that raises the `max_tokens` cap to 300,000 on supported models. Claude Opus 5.6 and Claude Sonnet 5.6 do not support it, so `supportedModel` below must never hold either one.

```java
import com.anthropic.models.beta.messages.batches.BatchCreateParams;

BetaMessageBatch batch = client.beta().messages().batches().create(BatchCreateParams.builder()
    .addBeta("output-300k-2026-03-24")
    .addRequest(BatchCreateParams.Request.builder()
        .customId("manual-1")
        .params(BatchCreateParams.Request.Params.builder()
            .model(supportedModel)
            .maxTokens(300000L)
            .addUserMessage("Translate this manual into Spanish: " + manualText)
            .build())
        .build())
    .build());
```

Please keep four details intact when you edit.

First, the call begins with `client.beta()`. Any batch that depends on a beta feature travels through `client.beta().messages().batches()`.

Second, the import has `beta` in its package. A class with the same name, `BatchCreateParams`, also lives in `com.anthropic.models.messages.batches`, and that one matches the non-beta client. `BatchResultsParams` is duplicated in the same way, so check its import too.

Third, `.addBeta(...)` sits on the outermost builder, beside `.addRequest(...)`. Do not move it into `Request.Params`, where the model and prompt are set.

Fourth, the variable's type is `BetaMessageBatch`. That is the beta path's counterpart of `MessageBatch`.